**`workspace_id` or `workspace_ids`? I keep mixing them up**

*Using the Anthropic Python SDK for the Usage and Cost Analytics API. I remember passing `workspace_id="wrkspc_..."` as a string and reading `row.workspace_id`.*

Neither matches the shape of `client.beta.organization.analytics.usage.list`. The filter argument is plural, `workspace_ids`, and receives a list of `wrkspc_` IDs, even for one workspace. `group_by` is a list as well, and the value inside it is the singular string `"workspace_id"`. Returned rows are nested: the ID is under `row.group` and the token count is under `row.usage`.

```python
client = anthropic.Anthropic()

rows = client.beta.organization.analytics.usage.list(
    starting_at="2026-09-01T00:00:00Z",
    ending_at="2026-09-08T00:00:00Z",
    time_bucket_width="1d",
    workspace_ids=["wrkspc_01JwQvzr7rXLA5AGx3HKfFUJ"],
    group_by=["workspace_id"],
)

for row in rows:
    print(row.group.workspace_id, row.usage.total_tokens)
```